# Worked example: asking Claude one question with the Anthropic SDK for Go

The task is a small Go program that sends the question "What is a quaternion?" to the Claude API and prints the reply. The machine that runs it has the `ANTHROPIC_API_KEY` environment variable set.

```go
package main

import (
	"context"
	"fmt"

	"github.com/anthropics/anthropic-sdk-go/v2"
)

func main() {
	client := anthropic.NewClient()
	message, err := client.Messages.New(context.TODO(), anthropic.MessageNewParams{
		MaxTokens: 1024,
		Messages: []anthropic.MessageParam{
			anthropic.NewUserMessage(anthropic.NewTextBlock("What is a quaternion?")),
		},
		Model: anthropic.ModelClaudeOpus5_6,
	})
	if err != nil {
		panic(err.Error())
	}
	fmt.Printf("%+v\n", message.Content)
}
```

**The key.** No API key appears in the program. When none is passed, the SDK falls back to the environment and reads the key with `os.LookupEnv("ANTHROPIC_API_KEY")`. The option `option.WithAPIKey` is needed only by a program that wants to hand over a key explicitly, so it is absent here.

**The call.** `client.Messages.New` receives two arguments. First comes a context, here `context.TODO()` from Go's standard `context` package. Second comes an `anthropic.MessageNewParams` struct that describes the request. This program fills in three of its fields: `MaxTokens` is 1024, `Messages` holds the single user question, and `Model` is `anthropic.ModelClaudeOpus5_6`.

**The result.** Two values come back, a message and an error. The program tests `err != nil` before it does anything with the message, and it panics with the error text if the call failed. Only after that test does it read the reply, which is held in `message.Content` and printed with the `%+v` format verb.